# How to Set Up the Anthropic Terraform Provider on the Claude API

These steps configure the Anthropic Terraform provider, which is in beta, for the Claude API.

**1. Check Terraform.** You need version 1.11 or later. Write-only secrets require it.

**2. Write the root module.** Three blocks make up the basic configuration:

```hcl
terraform {
  required_providers {
    anthropic = {
      source  = "anthropics/anthropic"
      version = "~> 0.3.0" # replace with the newest minor version on the Registry
    }
  }
}

variable "organization_id" {
  type = string
}

provider "anthropic" {
  organization_id = var.organization_id
}
```

The first block names the provider and limits it to one minor version, which matters because a beta provider can introduce breaking changes. The second declares an input variable, and the third hands that variable to the provider.

**3. Find your organization ID.** It is a UUID. Copy it from the Organization settings page in the Claude Console, or log in with the Anthropic CLI and read it from the output of `ant auth status`.

**4. Supply the ID.** The Claude API makes `organization_id` mandatory, and the provider block is the only place that can set it. To keep the value outside the file, export it as `TF_VAR_organization_id`, which fills the declared variable and so reaches the provider block.

**5. Decide on `workspace_id`.** You may omit it. The credential normally determines which workspace the provider acts in, and if you set a `workspace_id` that disagrees with the credential, the provider stops. One exception exists from provider 0.2.0: an API key that has no workspace scope, and is not an Admin API key, acts in the workspace named by `workspace_id`.

**6. Initialize and commit.** Run `terraform init`, then add `.terraform.lock.hcl` to version control.